Claude Haiku 5.5 bills any request with a prompt over 100,000 tokens at higher long context prices, so a handful of very long requests can make up most of a bill. Anthropic's 79-task Claude Managed Agents run of October 7, 2026 showed this: roughly 5% of the model's requests exceeded 100,000 tokens and accounted for 73% of its token cost. As a result, the tasks cost about 75% less than on Claude Haiku 4.5, a smaller drop than the price reduction of up to 90%.